**Defaults, please: no `permission_policy` anywhere in my Claude Managed Agents config. What applies to each tool?**

It depends on the kind of tool:

| Tool kind | Policy when you set none |
|---|---|
| Agent toolset (`agent_toolset_20260401`, the built-ins such as `bash` and `read`) | `always_allow` |
| Custom tools (run by your application) | `always_allow` |
| MCP toolsets (`mcp_toolset`) | `always_ask` |

So built-in tools run without a prompt, custom tool calls reach your application marked `allow`, and MCP calls wait for your confirmation. The third policy, `auto`, has the server evaluate each call, and neither the agent toolset nor an MCP toolset starts on it. To get it, write it out:

```json
{
  "type": "agent_toolset_20260401",
  "default_config": { "permission_policy": { "type": "auto" } }
}
```